On her first week at a startup, a data analyst wants her AI assistant to look things up in the company chat. She asks a colleague what has to be in place before she tries.

The Slack plugin, kept under `partner-built/slack` in Anthropic's knowledge-work-plugins repository, has two prerequisites for setting up the Slack MCP server, the hosted server through which the assistant reaches Slack. First, she needs either Cursor IDE or the Claude Code CLI installed. Second, she needs access to a Slack workspace in which the workspace admin has approved MCP integration.

Installing software on her own machine satisfies only the first condition. The administrator's approval is required before the feature can be used at all, so her next step is to check with the workspace administrator whether it has been granted.